**The cookbook's Observability Agent only has GitHub access, right? No other tools?**

That's mistaken. In the architecture diagram for the Observability Agent, one of the Claude Agent SDK recipes in Anthropic's claude-cookbooks repository, the agent has a second branch alongside the GitHub MCP Server. That branch is labeled Tools and holds two entries: WebSearch, and Read, which is for reading files. The diagram expresses it this way:

```
Agent --> Tools[Tools]
Tools --> WebSearch[WebSearch]
Tools --> Read[Read Files]
```

So the diagram shows the agent reaching GitHub through the MCP server, with WebSearch and Read available as tools separate from that server.